A person asking for their data may not receive everything, and the reply tells them what was held back. Every withheld category appears with the exemption claimed and the reason, as in the template's example of internal security logs whose disclosure "would compromise security measures," and a line records that other individuals' data was redacted from support correspondence. In the dsar-response skill of Anthropic's claude-for-legal privacy-legal plugin, these disclosures sit in the access-request response template under the heading "Data we did not include."